After describing his `get_current_datetime` function to Claude, a hobbyist building a home dashboard in Python expected the reply to contain the time. What came back was a short sentence and a structured request naming his function, and the function never ran.

That is the expected division of work in tool use with Claude's Messages API. Claude supplies instructions in a ToolUse block, the part of the assistant message that states which tool to call and what parameters to use. Executing the function is the job of the developer's code.

His program has to extract the tool call information from the block, namely the function name and its input parameters, and run `get_current_datetime` itself. It then sends the result back to Claude together with the complete message history. The final response from Claude arrives after that second request.